The MCP Registry's versioning guidance asks aggregators, the services that consume server listings from the MCP Registry, to try reading each published server version as a semantic version whenever they can. This is a SHOULD recommendation, not a MUST requirement. Parsing will not always succeed, because the registry accepts any version string format in `server.json` except ranges: `1.0.0` and `2.1.3-alpha` are semantic, while `2025-06-18` is an allowed non-semantic date. The MCP Registry is currently in preview, so breaking changes or data resets may occur before general availability.